**Q: Admin question: in Claude's "Ask [Your Company Name]" project, does everyone get the same search results, or are per-user permissions respected?**

Per-user permissions apply, with one exception. In that company-wide project, results follow each person's own permissions in each connected tool, so two people asking the same question can get different results. The exception is a custom connector set up with a shared credential, such as an API key. For that connector, everyone using the project sees whatever the credential can access. Check what a shared credential can reach before you connect it to the project.